# Code review: header validation in an MCP Streamable HTTP server

This Python function comes from a server implementing the Model Context Protocol (MCP) Streamable HTTP transport, revision 2026-07-28. It compares a mirrored HTTP header with the matching value in the JSON-RPC body.

```python
def matches(header_value, body_value):
    return header_value == str(body_value)

# on failure: respond with status 400 and an empty body
```

**Encoded values fail.** Clients wrap unsafe values in a Base64 sentinel, `=?base64?{Base64EncodedValue}?=`. For `Mcp-Name` and `Mcp-Param-{Name}` (headers that carry tool parameters), the server MUST decode before comparing.

**Integers are compared as text.** Servers SHOULD compare integer parameters numerically, so that `42.0` and `42` count as equal.

```python
import base64
from decimal import Decimal

def decode(v):
    if v.startswith("=?base64?") and v.endswith("?="):
        return base64.b64decode(v[9:-2]).decode("utf-8")
    return v

def integer_matches(header_value, body_value):
    return Decimal(decode(header_value)) == Decimal(str(body_value))
```

**Failure cases are missing.** A mismatch is only one condition. Validation also fails when a required standard header (`MCP-Protocol-Version`, `Mcp-Method`, `Mcp-Name`) is not sent, or when a header value contains invalid characters.

**The empty body is non-conforming.** Alongside `400 Bad Request`, a server MUST send a JSON-RPC error response with code `-32020` (`HeaderMismatch`), a number taken from the sub-range reserved for protocol-defined errors. It signals headers that contradict the body or required headers that are missing or malformed.

**A note on retries.** Multi Round-Trip Requests (MRTR) embed server-to-client interactions, such as elicitation, in results as input requests. An MRTR retry repeats the original `Mcp-Method` and `Mcp-Name`, so those headers will not mark it as a retry. The handler has to look in the body for `inputResponses` or `requestState`.